Whether to contact a dementia patient's family or silently restaff a shift is the kind of tradeoff a home care agent has to weigh. Anthropic's case study says Claude's contextual reasoning enabled agents that do this instead of pattern-matching to the most common response, and that structured tool calling allowed precise orchestration of an electronic medical record, a phone system, and several communication channels with protected health information kept contained. The agents were built by Zingage, which had evaluated Claude Sonnet 4.5 and Claude Opus 4.5.